**Q: I'm nervous about `/clear` in Claude Code. Does it delete my project setup? And can I get the chat back if I regret it?**

Your setup is safe, but the chat is not recoverable. `/clear` wipes the conversation and starts fresh. Only the chat history is removed, and your `CLAUDE.md` and project files remain available. Running it whenever you switch tasks is the single most effective lever for both quality and cost in Claude Code. The warning is that `/clear` cannot be undone. If you might still need something from the history, copy it out first, or run `/compact` instead, which keeps a summary rather than wiping everything.